Getting UIFlow 2.0 firmware and the Claude Buddy + Hello + Snake app bundle onto an M5Stack Cardputer-Adv starts with two actions from the user: plugging the device in over USB-C and typing one slash command in Claude Code. Claude clones `moremas/build-with-claude`, detects the connected device, does the flashing and installs the apps. The command is `/maker-setup`, and it belongs to Anthropic's cwc-makers plugin for the Code-with-Claude Makers kit.